**The Claude Enterprise security center**

The security center is a page in the Organization settings of Claude Enterprise, which Anthropic announced in beta on November 5, 2026. It gathers an organization's Claude security settings for chat, Cowork, and Claude Code on one page and compares them with Anthropic's recommended configuration, so a security team does not have to review them setting by setting.

Each control on the page appears with its current value, the recommended value where one exists, and a link to the setting where it can be changed. The page also points out which settings are new or recently changed. Because the security center checks the configuration every time the page loads, the controls that it checks automatically reflect the organization's current settings. An organization that has the Compliance API can read the same results through that API.

Human review happens through attestations, a shared workspace for security reviews. Admins can work through the process together once, recording the current state of each control, accepting risks, and flagging issues in one place.

The page can be downloaded as a report to share with auditors and relevant stakeholders. That report distinguishes the controls that the page checked automatically from those that an Owner confirmed. Anthropic sets a limit on what the security center represents: it is guidance based on Anthropic's recommendations, and it is not a certification or a guarantee of compliance with any law or standard.